**Finding complete Claude Agent SDK examples**

Developers who have finished a small first project with the Claude Agent SDK often want to see a whole agent rather than short option snippets. An email assistant and a research agent are among the complete examples available for that purpose. They are published on GitHub under the `anthropics` account, in the repository at https://github.com/anthropics/claude-agent-sdk-demos.